`Not executed: an earlier action in this turn failed.` is the exact text that the Claude API's browser toolset (`browser_toolset_20260801`) expects for skipped calls. When one browser call fails, the application returns `is_error: true` with a description for that call and executes nothing further in the turn. Each remaining call still receives a `tool_result`, marked `is_error: true` and carrying that sentence verbatim, because an unanswered call makes the next request fail.